Plugins for a garden-planning app can be installed in the middle of a chat, and each one gives Claude a new ability. The app runs on a platform that doesn't take the `inline-tools-2026-09-15` beta header, so the developer can't define the new tool inside a system message.

A two-step route exists, using the beta header `mid-conversation-tool-changes-2026-07-01`. First, add the tool to the end of `tools` with `defer_loading: true`. On models with preserved thinking, a prefix check confirms that what came before Claude's thinking is unchanged, and appending a deferred tool doesn't count as a change. Second, offer the tool by name:

```json
{
  "role": "system",
  "content": [
    { "type": "tool_addition", "tool": { "type": "tool_reference", "name": "frost_dates" } }
  ]
}
```

Once a message refers to the tool, updating or removing its entry in `tools` does count as a change.